Aisha handles onboarding at an architecture firm. She has a list of identifiers like `user_01WxYzAbCdEfGhJkMnPqRsTu` for the people in a new-hires group, and she cannot tell who they are or where to send a welcome note.

The Claude API's List Compliance Group Members endpoint pairs the two pieces of information she needs. A call to `GET /v1/compliance/groups/{group_id}/members`, with the group's ID in the path, returns a `data` array of members. In each member object, `user_id` is the member's user identifier, written as a tagged ID such as `user_01WxYzAbCdEfGhJkMnPqRsTu`, and `email` is the member's email address, such as `jane.doe@example.com`. Both are strings.

Aisha asks a developer to export those two fields side by side, then matches each identifier on her list to its address.